**Q: How does the tax-season-organizer skill decide from Xero whether a contractor has given me a W-9?**

It looks at the tax number field on Xero's contact record. An empty field is treated as no W-9 on file. In year-end mode, this skill from Anthropic's small-business plugin captures four things per contact: name, whether a tax ID is present, total paid and payment dates. Its guide gives a worked example, labeled as shape only:

```
Xero 1099 summary, tax year 2025:
  Rivera Design Co        USD 14,200   tax ID on file
  M. Okafor               USD  2,850   no tax ID — collect W-9
  Northgate Electrical    USD    580   under threshold — near-threshold list
```

M. Okafor has no tax ID, so that line says to collect a W-9.